**Proxying OpenTelemetry and stopping release-note fetches in Claude Code**

Two network-related changes landed in Claude Code 2.0.17. For setups that use a proxy, the OpenTelemetry (OTEL) side of Claude Code started supporting `HTTP_PROXY` and `HTTPS_PROXY`. For users who do not want Claude Code to fetch release notes, that fetching was added to what the following variable turns off:

```
CLAUDE_CODE_DISABLE_NONESSENTIAL_TRAFFIC
```